# Questions and answers: bundle credentials and secret references with the self-hosted Agent Proxy

Claude Code sessions behind the self-hosted Agent Proxy get credentials and allowed domains from bundles. A credential can use a secret reference, written `secret:<id>`, that names an entry in the proxy's secrets file.

**Why did the host receive the text `secret:<id>` itself?**
The credential needs to be entered again, this time with the **Use secret references from your self-hosted agent proxy** checkbox selected.

**What should I check when a request that uses a secret reference is refused?**
Start by confirming that `SELF_HOSTED_AGENT_PROXY_SECRETS_FILE` is set. Then confirm that the secrets file contains the id, then that the value is present and not empty, and last that the entry's `allowed_hosts` includes the host. Keep to that order.

**Do I have to restart the proxy after a correction?**
Yes, if you changed the secrets file or a setting. No restart is needed for a new `file:` value, which takes effect on a running proxy.

**Can a bundle entry for `api.anthropic.com` cause errors?**
It can. A bundle credential for that host is one cause of repeated `agent_proxy_forward_complete` log lines whose `http_status` is 401. The same lines can come from listing the host in a bundle's allowed domains when the runner, which runs the sessions, registers directly instead of through the proxy.

**How do I clear those 401 lines?**
Remove `api.anthropic.com` from your bundles in both places, the credentials and the allowed domains.